A list of approval-free steps is prompt text naming the routine actions that Claude Fable 5.2 may take without checking in first. It is one fix for an agent that asks for approvals it does not need. The list has to be specific, because a general instruction to act more freely is too vague. Naming these steps does not replace the developer's safeguards: risky or irreversible actions should still go through a confirmation step that the developer controls.